`differentiation.json` is the file into which Anthropic's `k12-lesson-differentiation` skill writes a differentiated lesson, and the skill's math mapping defines several fields of its `shared` data. The subject is a fixed string, the two standard fields carry the CCSS-M (Common Core State Standards for Mathematics) standard verbatim, and the anchor task holds the problem context or hook common to all tiers.

```
shared.subject: "Mathematics"
shared.standard_code / shared.standard_text: the CCSS-M standard, verbatim
shared.anchor_task: the shared problem context / hook
```